**Q: My script printed `GITHUB_TOKEN` in a Claude Code cloud session and got `proxy-injected`. Is my auth broken?**

No, that value is expected. If you set neither `GH_TOKEN` nor `GITHUB_TOKEN` in the cloud environment's settings and the GitHub proxy is handling authentication for your Claude Code cloud session, both variables read as the placeholder string `proxy-injected` in the commands Claude runs. The proxy substitutes your real credentials on outbound GitHub requests.

As a result, `gh api` calls for attached repositories work without a token of your own. A script that reads `GITHUB_TOKEN` directly, however, receives the placeholder and not a usable token. To see whether your session has the placeholder or a token you set, ask Claude to run:

```bash
echo $GH_TOKEN
```